`x11vnc`, placed in front of an existing X display, also works as the VNC server for Anthropic's Computer Toolset Quickstart:

```bash
x11vnc -display :0 -nopw -localhost -forever
```

The quickstart's README notes a drawback. Because `x11vnc` polls the screen, a screenshot taken right after an input can show the screen from before that input. The model, which is `claude-sonnet-5-5` unless `MODEL` says otherwise, then repeats the action or takes another screenshot. The server has no password, so `-localhost` keeps it local.